**Q: I connected an MCP server to my Claude Managed Agents agent for two tools. The rest stay off until I list them, right?**

No. An MCP toolset in Claude Managed Agents (beta) enables everything the MCP server exposes unless you configure it otherwise, so your agent has more than those two tools if the server offers more.

Set `default_config.enabled` to `false` on the MCP toolset and then enable your two tools by name. The field is `defaultConfig.enabled` in Java and PHP and `DefaultConfig.Enabled` in C# and Go. This setup also protects you from changes on the server's side: any tool the server adds later remains off. While you are in the configuration, remove any MCP servers that the agent does not use.